`client.beta.organization.claude_tag.slack_channels.list` in the Python SDK lists channels through the Claude Tag API (beta, Claude Enterprise organizations only), and iterating over its result fetches more pages as needed, so `limit` doesn't cap the total. The `slack_workspace_id` argument here is Slack's own workspace ID.

```python
client = anthropic.Anthropic()

channels = client.beta.organization.claude_tag.slack_channels.list(
    slack_workspace_id="T01ABCD2EFG"
)

for channel in channels:
    print(f"{channel.id}: {channel.slack.channel_id}")
```

The `ant` CLI also pages automatically. With cURL, or with the CLI's `--format raw`, each page needs its own request.